**What a successful user profile deletion looks like on the Claude API**

An HTTP 200 status together with a small JSON object shows that a user profile deletion went through on the Claude API. For the profile `uprof_011CZkZCu8hGbp5mYRQgUmz9`, the object is:

```json
{"id": "uprof_011CZkZCu8hGbp5mYRQgUmz9", "type": "user_profile_deleted", "user_profile_id": "uprof_011CZkZCu8hGbp5mYRQgUmz9"}
```

Of the two matching identifiers, `id` is deprecated and `user_profile_id` is preferred. This is the success response of the Delete User Profile endpoint, which handles `DELETE` requests to `/v1/user_profiles/{user_profile_id}`.